An interactive-fiction studio stitches long scenes together from several Claude replies. Whenever a reply hits the output limit (`stop_reason` of `max_tokens`), its code saves the text so far, sends it back as an assistant message, and asks Claude to continue. After the team turns on a beta option that lets one turn span several requests, passages start vanishing at the joins.

That option is Resumable Messages, a beta feature of the Claude Messages API. When a request enables it, the response `content` leaves out the incomplete block. The studio's stitching code collects text from `content`, so whatever was in the unfinished block can be lost.

Any request with Resumable Messages enabled should drop the accumulate-and-continue pattern and follow the Resumable Messages procedure for resuming a turn. The stitching approach remains an option for requests that do not enable the beta.